**Q: How does tres-report-create wait for a TRES report to finish?**

The tres-report-create skill, in the TRES Finance plugin for Claude Code, polls: it has Claude query the latest report by name and act on its `status`. With `IN_PROGRESS`, Claude waits about 60 seconds (for example `sleep 60` in a shell) and queries again. With `DONE`, the `link` field holds the presigned download URL and the workflow proceeds. `ERROR` means that the report generator rejected the inputs, such as a missing required filter. In that case the instruction is to read the failure message, fix the params and re-trigger, and not to silently retry the same call. The loop repeats up to 10 times, with roughly 60 seconds between attempts.